Consider a Claude Code background session started from a multi-repo workspace folder, which is not itself a git repository, that later entered a worktree. Deleting it always failed until v2.1.214, which resolved cleanup from the worktree rather than from the starting directory. Agent view (`claude agents`, research preview) could then delete the session as long as the worktree belongs to a git repository. The release fixed a second constant refusal too: once the background service had gone idle, a completed session could be removed either from agent view or with `claude rm`.